`github.com/modelcontextprotocol/go-sdk/mcp` is the package path of the Go SDK used to build Model Context Protocol (MCP) servers. In the MCP weather server tutorial for Go, it is the dependency installed after the module is initialized. Add it to the project with `go get`:

```bash
go get github.com/modelcontextprotocol/go-sdk/mcp
```

Then bring it into the source file under the same path:

```go
import (
	"github.com/modelcontextprotocol/go-sdk/mcp"
)
```